**Agent identity (Claude Tag)**

Agent identity is the Claude Tag term for the service accounts Claude acts with. Claude Tag is the second generation of the Claude app in Slack, and its agent identity has three parts. In Slack, Claude acts as the Claude app. On code, it acts as the Claude GitHub App. For every other tool, it uses the credentials that an admin provisions.